Finding out which kinds of output are expensive for a team to produce with Claude, and which are cheap, calls for an average spend per session for each kind. A smart report on a Claude Enterprise plan supplies that figure, and the part of the report that holds it is titled "Cost per session by type of output."